**Do company limits hold while the app is still starting?**

Femi administers Claude Desktop for a design studio. He had restricted web browsing inside the app and the saving of server passwords. A developer asked him what happens in the first moments after launch, or on a flaky train connection, when the company's settings haven't arrived.

Claude Desktop v6.6395.0 (2026-11-17) addressed this case in Code. Admin restrictions on the built-in browser and on saved SSH passwords became remembered from an earlier launch. They hold while the organization's settings load, and they hold when those settings can't be reached.

The change covers those two kinds of restriction, and it draws on what the app received at an earlier launch. It doesn't apply to third-party deployments, so an administrator of one shouldn't count on it. Femi's studio isn't such a deployment, so he can tell the developer that both limits stay in place.